Some tasks break naturally into stages that must happen in order, because a later stage needs what an earlier one produced. Extracting structured data from text and then formatting it is one such task: the values have to be pulled out before they can be arranged. Running one LLM call per stage, with every call working from the prior results, is the workflow that Anthropic's December 2024 Claude Cookbook notebook "Basic workflows" demonstrates in sample code under the name prompt chaining.